**Finding the GPO that sets "Log on as a service"**

*Claude Desktop's VM is blocked by policy on Windows. Which GPO is doing it? Some of our laptops are Arm64.*

Create a `gpresult` report and use it to find the Group Policy Object that sets **Log on as a service** for the device. In an elevated Command Prompt, run this command, then open `gpresult.html` from the current folder:

```
gpresult /scope computer /h gpresult.html
```

An Arm64 device needs a different command, because on Arm64 versions of Windows only the copy of `gpresult` in `SysWOW64` works with `/h`, according to Microsoft's gpresult reference:

```
%windir%\SysWOW64\gpresult.exe /scope computer /h "%USERPROFILE%\gpresult.html"
```

In that case, open `gpresult.html` from the `%USERPROFILE%` folder. Claude Desktop's virtual machine needs that right for the `NT VIRTUAL MACHINE\Virtual Machines` group.